**`MonitorOutput` in the TypeScript Agent SDK**

`MonitorOutput` is what the `Monitor` tool returns in the TypeScript Agent SDK. Its `taskId` is the background task ID of the running monitor, and `timeoutMs` comes with it. Using that ID with the `TaskStop` tool cancels the watch early. The optional `endsWithFinalResponse` is `true` when the monitor stops at the calling subagent's final response.

```typescript
type MonitorOutput = {
  taskId: string;
  timeoutMs: number;
  persistent?: boolean;
  keptInSandboxByCheck?: boolean;
  endsWithFinalResponse?: true;
};
```